Dataset summaries, data quality, schema information, query guidance and data types are the subjects named by a group of five tools in one Claude marketplace plugin. Their exact identifiers are `get_dataset_summary`, `validate_data_quality`, `get_schema_info`, `get_query_guidance` and `search_data_types`. All five belong to Yardi Matrix, the real estate market intelligence plugin that can be added to Claude.